**Will Claude Desktop show my provisioning tool's login prompt?**

*Our VM tool asks for a sign-in the first time, and big images sometimes take a quarter of an hour to build. I figured Desktop opens a terminal and waits until it's done when someone clicks Create.*

It does neither. The program in an `sshHostCommands` entry, the setting that lets users create a remote machine from Claude Desktop, is started with no terminal and no input, so a user has nowhere to answer a prompt. Have people sign in to your tool from a terminal beforehand. There is also a time limit: Desktop stops the program after 10 minutes, so a 15-minute build won't finish. A machine that your command made remains even if Desktop didn't save its host, and someone has to delete it with your tool.